An uncapped indemnity does not always stand alone: a broad limitation of liability may partially mitigate it. Because contract clauses interact in this way, Claude is told to finish reading the whole agreement first and flag issues only afterward. That instruction, along with the indemnity example, appears in the clause-by-clause analysis step of review-contract, the contract review skill in Anthropic's Legal Productivity Plugin.